**Q: Got `timeout_error` on a workflow run that did no work for ages because I'd interrupted the session. How can a paused run time out? (Claude Managed Agents)**

Pausing doesn't necessarily stop the clock. In Claude Managed Agents (beta), a `user.interrupt` stops the agent's turn but ends no dynamic workflow run, and the runs may pause afterwards. A paused run's lifetime might keep passing while it sits there, so it can end with `timeout_error` without doing any more work.

Treat an interrupt as a short stop rather than a way to park a run. Once you know what you want, send a `user.message` asking the agent either to continue its runs or to stop them. A stopped run ends with `result.type: "stopped"` instead.